**Budgets after turning on the longer cache**

Nadia tracks engineering costs at a startup. The administrator wants Claude Code to keep its prompt cache for an hour in place of five minutes, and Nadia asks whether the team's spending caps will still reflect what is being spent.

The team uses a Claude apps gateway, where `promptCacheTtl: 1h` in a managed policy requests the one-hour TTL (cache lifetime) and spend limits cap usage. One-hour cache writes cost more than five-minute writes, so the change raises the price of each write.

The gateway's spend limits count that higher rate only when the gateway server runs Claude Code v2.1.286 or later. The TTL key itself needs just v2.1.242 on the server and clients, so a server between those versions can request one-hour writes without counting their higher rate. Nadia should have the server upgraded to v2.1.286 or later first.